A math tutor system prompt, a string of guidance sent with a Claude API request, changes Claude's reply to a question like "How do I solve 5x + 2 = 3 for x?" dramatically. With the prompt, Claude holds back the full solution and asks guiding questions such as "What do you think would be a good first step to isolate x?" Without any system prompt, Claude immediately gives a complete step-by-step solution. That might be helpful, but it doesn't encourage the student to think through the problem.